One Markdown file is enough to define both the settings and the instructions of a Claude API agent. Settings such as `name: Summarizer` and `model: claude-opus-5-6` go in the frontmatter, the block between the two `---` lines, and the text underneath serves as the system prompt. Save it under `agents/`, because the path is how the file gets recognized as an agent. Then pass it to `ant apply`, which needs `ant` CLI 1.30.0 or later:

```bash
ant apply agents/summarizer.md
```